Every Monday, a startup founder assembles the same short note on how much cash the company holds. She also worries about missing a jump in how fast the company is spending, and before each board meeting she loses an evening to preparing a report. All three chores repeat, and all three draw on financials kept in Digits.

The Digits plugin in the Claude plugin marketplace names these jobs. Its listing says that, besides asking one-off questions, users can configure Claude to automate recurring tasks, and it gives three examples: weekly cash summaries, burn rate alerts and board-ready reports. Burn rate is the pace at which a company spends its cash.

The listing describes the plugin as turning Digits financials into a live data feed for Claude. The founder would add it through "Add to Claude" at claude.com/marketplace/plugins/digits and then configure Claude for each recurring task.